# The Protocol Foundation File in the clinical-trial-protocol Skill

The clinical-trial-protocol skill, part of the healthcare plugin in the anthropics/healthcare GitHub repository, is a Claude Code skill that drafts preliminary clinical trial protocols for medical devices or drugs. It works in steps and saves its results as waypoint files in a `waypoints/` directory. Step 2, the Protocol Foundation subskill defined in `02-protocol-foundation.md`, produces the first half of the protocol's twelve sections.

Its main product is `waypoints/02_protocol_foundation.md`. Claude is told to create it as a new markdown file, with the title page first and Sections 1-6 after it. The expected result is about 1,500 lines and about 100KB.

The title page has a fixed list of required parts: a metadata table, the protocol ID, a confidentiality statement, sponsor information, the title, regulatory IDs and a footer. The subskill's example completion summary names the six sections that follow it:

1. Statement of Compliance
2. Protocol Summary (Synopsis, Schema, Schedule of Activities)
3. Introduction (Rationale, Background, Risk/Benefit)
4. Objectives and Endpoints
5. Study Design
6. Study Population (Inclusion/Exclusion Criteria)

Stopping at Section 6 is deliberate. The subskill's notes explain that limiting the work to these six sections keeps the output well within token limits. The foundation serves as the structural framework, and later phases append intervention details and operational content to it until the protocol is complete.

One existing file appears in the subskill's output list under the heading "NOT updated yet": `waypoints/intervention_metadata.json`. Its update comes after Step 4 completes.